**Q: New to this. What does Claude actually see when my Agent SDK session starts, and what's the "init" message in my stream?**

At the start of a Claude Agent SDK session (TypeScript or Python), Claude receives your prompt together with three other inputs: the system prompt, the tool definitions, and the conversation history. The SDK yields a `SystemMessage` with subtype `"init"` at this stage. A `SystemMessage` reports a session lifecycle event, and the `"init"` one contains the session metadata for the run. It is not always the first item in the stream: when a `SessionStart` or `Setup` hook runs during session startup, that hook's lifecycle messages arrive before the `init` message.